Four statements are enough to trace Claude API traffic from a synchronous Python client: one print before forwarding, the forwarding call, one print afterward, and a return. The outgoing line starts with `->` and shows method and URL, while the incoming line starts with `<-` and shows the status code. Wrapped in a function with types imported from `anthropic` and `Any` imported from `typing`, these statements form a logging middleware for the Anthropic Python SDK:

```python
from typing import Any

from anthropic import Anthropic, APIRequest, APIResponse, CallNext


def logging_middleware(request: APIRequest, call_next: CallNext) -> APIResponse[Any]:
    print(f"-> {request.method} {request.url}")
    response = call_next(request)
    print(f"<- {response.status_code}")
    return response


client = Anthropic(middleware=[logging_middleware])
```